**Q: I'm new to Claude Code's agent proxy. When an owner turns down a credential that someone sent through a provisioning link, does the feed log it as a revoked link or as something else?**

It has its own activity type. A provisioning link is a one-time link that lets a teammate without the owner role submit a credential. When an organization owner rejects the submitted credential, the Compliance API activity feed (`GET /v1/compliance/activities`) records `ccr_agent_proxy_provisioning_credential_rejected`. The rejection deletes the credential, deletes its disabled rule and revokes the link. The owner is the actor, and the submitter is recorded for attribution.

`ccr_agent_proxy_provisioning_link_revoked` describes a different case: an organization owner revoked a link that was still unfilled, meaning no credential had been submitted through it.